The ap-processor skill in Anthropic's small-business plugin has Claude reconcile a vendor statement's open items against the ledger and reads three outcomes. An item on the statement but not in the books is a bill the owner never received, and the step is to ask the vendor for a copy. An item in the books but not on the statement is often already paid and applied, so it should be confirmed before chasing. When amounts disagree, a credit memo or a partial payment is usually the reason.